**Reference: outside standards and tools cited for pre-release security**

Anthropic's article "Preparing your security program for AI-accelerated offense" points to existing frameworks and tools when it advises finding bugs before shipping them. Each entry below gives the role Anthropic assigns.

**CISA's Secure by Design pledge.** Anthropic recommends adopting Secure by Design practices and treats the pledge commitments as a reasonable minimum bar. The commitments it lists are multi-factor authentication by default, no default passwords, and transparent vulnerability reporting.

**CodeQL.** On GitHub, this is the most common starting point for static application security testing (SAST). SAST tooling that runs as a continuous integration action with OWASP Top 10 and language-specific rule sets is widely available, in open-source form and built into code hosting platforms.

**Memory-safety roadmaps.** CISA, the NSA and the NCSC have published these. They support Anthropic's preference for memory-safe languages in new code, since a large share of severe vulnerabilities are memory-safety bugs that do not occur in Rust, Go, or managed runtimes. Existing C/C++ does not need rewriting, though AI-assisted rewrites are increasingly viable; new C/C++ should require a justification.

**OWASP Application Security Verification Standard.** It defines what "passing" a test looks like at three levels of rigor. Anthropic cites it alongside the advice to add static analysis and AI-assisted code review to continuous integration and to block merges on high-confidence findings, fixing the tooling rather than dropping the check if false positives make that impractical.

**SLSA.** This security framework grades build security: its lower levels establish which commit produced which artifact, and its higher levels make the build verifiable. It matters because injecting code between commit and deployment spares an attacker from finding a vulnerability. OpenSSF's reusable workflow produces SLSA Level 3 attestations from GitHub Actions, with significantly less work than the spec suggests, according to Anthropic.